A school's timetable program shows a grid far wider and longer than the window, beside a separate class list. The developer's agent has to reach Friday afternoon in the grid, which means moving both sideways and down.

The `scroll` member of Claude's computer use toolset, `computer_toolset_20260801`, does this. `scroll_direction` is `"up"`, `"down"`, `"left"`, or `"right"`, and `scroll_amount` is the number of scroll-wheel clicks. The optional `coordinate` sets where to scroll, for instance over the grid, and without it the scroll happens at the current cursor position. Optional `text` names modifier keys. This call scrolls down three clicks:

```json
{
  "type": "tool_use",
  "id": "toolu_01Yc5h8UmZ2xNv4qA7bP9fRd",
  "name": "scroll",
  "toolset_name": "computer",
  "input": {
    "coordinate": [500, 400],
    "scroll_direction": "down",
    "scroll_amount": 3
  }
}
```

The application carries out the scroll on its own display.